**Q: We're retiring the server that runs our Claude Enterprise MCP tunnel next quarter. How do people migrate it? And is there any other reason to run more than one install?**

Migrate by overlapping. One MCP tunnel in Claude Enterprise can be served by several installs of the tunnel stack, so you add an install on the new cluster or host and afterward remove the old install. Removing one install this way leaves the tunnel and its connectors in place.

The other reason to use several clusters or hosts is availability: you want the tunnel to keep serving when one cluster or host stops. In both situations, keep the total across all installs at three tunnel clients or fewer.